**Q: Where does my MCP client say "I can handle tasks"?**

In its per-request capabilities. MCP Tasks is an extension identified as `io.modelcontextprotocol/tasks`, and a client declares it in the `extensions` field of `io.modelcontextprotocol/clientCapabilities`, which it sends inside each request's `params._meta`:

```jsonc
{
  "jsonrpc": "2.0",
  "id": 1,
  "method": "...",
  "params": {
    // Other fields...
    "_meta": {
      // Other fields...
      "io.modelcontextprotocol/clientCapabilities": {
        "extensions": {
          "io.modelcontextprotocol/tasks": {},
        },
      },
    },
  },
}
```

The extension's value here is an empty object. A server must never return a task to a client that left this declaration out. Declaring support doesn't force a task either, since the server decides per request whether to create one, and the server must also have opted in.